**Reducing a custom skill's token usage**

A custom skill for Claude can bundle several files next to SKILL.md, such as scripts, assets and additional documentation. If the goal is to spend fewer tokens when such a skill is used, the Claude Cookbook's advice is to refer to those files only at the point where they are actually required. The Cookbook's name for this technique is lazy loading.